# The Zoom Probe SDK Lifecycle, as Validated by the Zoom Plugin for Claude

The Zoom plugin is a partner-built Claude plugin for planning, building and debugging Zoom integrations, kept in the GitHub repository anthropics/knowledge-work-plugins. Its Probe SDK skill carries a reference file titled "Probe SDK Sample Validation and Drift Notes," stored at `partner-built/zoom-plugin/skills/probe-sdk/references/samples-validation.md`. The notes were checked against one sample repository, `zoom/probesdk-web`, and they record three lifecycle and architecture patterns as confirmed by that sample.

The first pattern concerns order. An application begins by initializing `Prober`, and diagnostics follow in stages once that initialization is done.

The second pattern concerns scope. The SDK draws an explicit line between two kinds of diagnostic call. Targeted checks are the narrow ones, and the notes name two of them: `diagnoseAudio` and `diagnoseVideo`. The comprehensive network probe is a separate call, `startToDiagnose`. A developer reading sample code should therefore treat an audio or video check and the full network probe as distinct operations with distinct method names.

The third pattern concerns what happens around the diagnostics. According to the plugin's notes, the SDK's cleanup methods and its stream lifecycle methods are "critical for stable page behavior." An integration that initializes `Prober` and runs its checks has covered only two of the three confirmed patterns until it also handles cleanup and streams.